**The `examples/gateway/aws` bundle**

`examples/gateway/aws` is a directory in the `anthropics/claude-code` GitHub repository that packages the Claude apps gateway on AWS example as code. It contains `setup.sh`, which scripts the provisioning steps for the ECS Fargate track; `gateway.yaml.example`, the configuration template; a `Dockerfile` for the runtime image; and a `terraform/` directory. The bundle is a working example for customer-managed infrastructure rather than a supported production deployment. Review it and adapt it to your own environment before relying on it.